**When was a work item assigned to a sandbox?**

The moment at which a Claude API work item was acknowledged and handed to a self-hosted sandbox is stored on the item as an RFC 3339 timestamp. Code that reads it has to allow for null, since the value is nullable. This timestamp is the `acknowledged_at` field of the beta `BetaSelfHostedWork` object, which is the object that the Acknowledge Work endpoint returns.